Rotating a secret that Terraform supplies through the beta `anthropics/anthropic` provider involves more than giving the variable a new value. On Terraform 1.11 or later, the secret travels from an ephemeral variable, like the one below, into a write-only argument whose name has the `_wo` suffix. The new value is sent by changing the companion argument, the one ending in `_wo_version`, which must also be set from the start.

```hcl
variable "credential_value" {
  type      = string
  ephemeral = true
}
```